"We'll need a bigger request limit," says a developer at a solar panel installer, assuming the screening server must download every uploaded PDF quote to learn how it is tagged.

That work isn't needed. In Inference hooks for Claude Enterprise, file checks (beta) send a file frame to the organization's AI security server, which answers allow or deny. Anthropic reads Microsoft Purview sensitivity labels from the bytes of Word, Excel, PowerPoint and PDF files itself, and reports the result in `file.sensitivity_labels.type` whether **Send file content** is on or off. Left at its default of off, that switch keeps the file's bytes and text out of the file frame.

This holds for file frames only. While **Check prompts and tool calls** is on, which is the default, a prompt frame can still carry text extracted from a quote that the server allowed.